A marketing-copy service on self-hosted Claude Managed Agents has converted all its sandbox objects on Google Kubernetes Engine (GKE). Sessions run, and the team is inclined to stop there and let GKE keep upgrading.

Step 5 of the move from Agent Sandbox `v1alpha1` to `v1beta1` is still due. It records `v1beta1` as the only stored version on four custom resource definitions (CRDs). Without it, later GKE versions refuse new sandboxes. The commands run once for the cluster, and only after step 4 has stored every object as `v1beta1`:

```bash
kubectl patch crd sandboxes.agents.x-k8s.io --subresource=status \
  --type=merge -p '{"status":{"storedVersions":["v1beta1"]}}'
kubectl patch crd sandboxclaims.extensions.agents.x-k8s.io --subresource=status \
  --type=merge -p '{"status":{"storedVersions":["v1beta1"]}}'
kubectl patch crd sandboxtemplates.extensions.agents.x-k8s.io --subresource=status \
  --type=merge -p '{"status":{"storedVersions":["v1beta1"]}}'
kubectl patch crd sandboxwarmpools.extensions.agents.x-k8s.io --subresource=status \
  --type=merge -p '{"status":{"storedVersions":["v1beta1"]}}'
```

A team with several environments on one cluster doesn't repeat them per namespace.